**My Express app parses JSON before my Zoom webhook handler runs. Which version of the body should go into the signature check, and how do I get it?**

Use the raw request body. The "Meeting + Webhooks + OAuth Refresh Orchestration" guide in the partner-built Zoom plugin (anthropics/knowledge-work-plugins) says to capture it in `express.json({ verify })` and use it for signature verification. The guide's `verifyZoomSignature` function reads it from `rawBody`, where `ts` is the `x-zm-request-timestamp` header and `secret` is the signing secret passed to the function:

```ts
const rawBody = (req as any).rawBody || JSON.stringify(req.body);
const msg = `v0:${ts}:${rawBody}`;
const expected = `v0=${crypto.createHmac('sha256', secret).update(msg).digest('hex')}`;
```

The function compares `expected` with the `x-zm-signature` header. If `rawBody` was never captured, this code falls back to re-serializing the parsed body.